**I just started on a support desk, and some of these threads run really long. Can I pick a category from the customer's first message and read the rest afterwards?**

The ticket-triage skill in Anthropic's customer-support plugin advises against that. The skill categorizes, prioritizes and routes incoming support tickets, and the first of its best practices is: "Read the full ticket before categorizing — context in later messages often changes the assessment". A label chosen from the opening message can be overturned by what comes further down. For example, a first message asking how to make a feature work reads as a How-to question. If a later message says the feature used to work and now doesn't, the skill's category tips class the ticket as a Bug.